Calling the Python helper `to_relative_coordinates` on an A4 page image shows the full rescaling path for the Claude API. The upload measures 1075x1520, and a standard-tier model processes it at 924x1307. Claude reports a table corner at (462, 653.5) in those resized pixels. The helper divides by 924 and 1307, giving 0.5 on each axis, and multiplying by 1075 and 1520 locates the corner at (537.5, 760.0) on the original page image.

```python
import math


def count_image_tokens(width: int, height: int) -> int:
    return math.ceil(width / 28) * math.ceil(height / 28)


def resized_size(width, height, max_edge=1568, max_tokens=1568):
    def fits(w: int, h: int) -> bool:
        return (
            math.ceil(w / 28) * 28 <= max_edge
            and math.ceil(h / 28) * 28 <= max_edge
            and count_image_tokens(w, h) <= max_tokens
        )

    if fits(width, height):
        return (width, height)
    if height > width:
        resized_h, resized_w = resized_size(height, width, max_edge, max_tokens)
        return (resized_w, resized_h)

    aspect_ratio = width / height
    lo, hi = 1, width
    while lo + 1 < hi:
        mid = (lo + hi) // 2
        if fits(mid, max(round(mid / aspect_ratio), 1)):
            lo = mid
        else:
            hi = mid
    return (lo, max(round(lo / aspect_ratio), 1))


def to_relative_coordinates(
    x, y, original_width, original_height, max_edge=1568, max_tokens=1568
):
    resized_w, resized_h = resized_size(
        original_width, original_height, max_edge, max_tokens
    )
    return (x / resized_w, y / resized_h)


rel_x, rel_y = to_relative_coordinates(462, 653.5, 1075, 1520)
print((rel_x * 1075, rel_y * 1520))  # (537.5, 760.0)
```